Getting Netlify help from Claude in Claude Code can be as simple as asking about a feature, for example "Add an edge function for geolocation-based redirects". Claude then draws on the skill relevant to that feature. Automatic activation has two conditions: the user is working on a Netlify project, and the plugin that supplies the skills has been installed. That plugin is Netlify Skills.